The `scope` field of a `SpendLimit` object, in the Claude platform's organization API, states what the spend limit applies to. It is a tagged union on `type`: the value takes one of several variant shapes, the `type` tells them apart, and each variant carries the identifier for its own scope. Three of the variants are `SpendLimitUserScope`, `SpendLimitSeatTierScope` and `SpendLimitRBACGroupScope`, and there are four more.